Read access to repository contents, write access to pull requests and `id-token: write` make up the permission set (`contents: read`, `pull-requests: write`, `id-token: write`) for two pull request review examples in `docs/solutions.md` of anthropics/claude-code-action. On an `ubuntu-latest` runner, their first step is `actions/checkout@v6` with `fetch-depth: 1`. Their second step is `anthropics/claude-code-action@v1`, authenticated with `anthropic_api_key: ${{ secrets.ANTHROPIC_API_KEY }}`. The two Claude Code Action examples built this way are "Review PRs from External Contributors" and "Custom PR Review Checklist".